Launch day for a pet-grooming scheduler's chat assistant is close, and one API call that points its Claude workspace at the company's bucket keeps coming back as a 400 error. The call names the bucket for two purposes, only one is rejected, and yet neither setting sticks.

This is how the Admin API attach request behaves for customer-owned storage with Enterprise Frontier Safeguards, which is in beta. When the bucket in `transcripts_storage` is refused, the failed check changes nothing, so the `safeguards_storage` value sent alongside it isn't attached either.

The team can resend the identical request with `transcripts_storage` removed. If Anthropic accepts it, the workspace ends up with only `safeguards_storage` attached. Acceptance isn't guaranteed: the shorter request can return `transcripts_storage_required`, in which case the team needs a bucket that can receive Transcripts and Safety Cases, or help from its Anthropic account team.